**How do I make, fetch and change a user profile from Python?**

*I'm new to the Anthropic Python SDK and need the basic calls for user profiles. I assumed an edit would be a PATCH request.*

All three calls live on `client.user_profiles`, and each one hands back a `UserProfile` object. Use `create(**params)` to make a new profile, which sends POST /v1/user_profiles. Use `retrieve(user_profile_id)` to read one, which sends GET /v1/user_profiles/{user_profile_id}. Edits go through `update(user_profile_id, **params)`, and that request is a POST to /v1/user_profiles/{user_profile_id}, not a PATCH.

```python
profile = client.user_profiles.create(**params)
profile = client.user_profiles.retrieve(user_profile_id)
profile = client.user_profiles.update(user_profile_id, **params)
```

In these lines, `params` stands for the request fields that you pass as keyword arguments.